The operations manager of a city utility worries that an automated defense system might shut down something important on its own and that her staff would find out only afterward. She wants to know where people stay in charge.

Anthropic's Zero Trust for AI agents guide addresses this with clear escalation paths, which it says keep humans informed and in control of defensive agents. Two rules follow. Automated responses should generate alerts for human review, so staff see what the system did. High-impact responses should require human approval even when automated systems recommend them. Under these rules, the manager's team is alerted whenever the system acts, and a major step waits for a person to approve it, even when the system recommends it.